**Can I report progress partway through a long tool call?**

*My test run takes minutes and I already told Claude it started. It would be nice to pass along some news in the middle without ending the call. Does the Messages API have anything for that?*

Async tools, supported on Claude Opus 4.8 and newer models, call this a progress update. It is a late result, meaning one sent after the call's first result, that is also a running result, meaning it has `status: "running"`. Use the `tool_use_id` of the original call:

```json
{ "type": "tool_result", "tool_use_id": "toolu_01", "content": "Half of the tests have run.", "status": "running" }
```

Because the status is `"running"`, the call remains open afterward. Be sure to include it: any other `tool_result` block, such as one with no `status` field, is a final result and would end the call.